**The trust boundary of `canary`**

In the Claude Cookbook recipe "The vulnerability detection agent" (April 22, 2026), claude-opus-4-7, running on the Python Claude Agent SDK, refined a threat model for `canary`, a local CLI that parses a file. A trust boundary is the line where less trusted input meets more trusted code. The sample model places that line between the untrusted file content and the parser. It does not place it between the caller and the process, since the two share the same uid.